`tool_use` and `tool_result` are companion content blocks in the Claude Messages API, and each lives under its own role. The first is Claude's call to a tool and goes in the `assistant` message. The second is the tool's output and goes in the `user` message directly after it.

```json
[
  {
    "role": "assistant",
    "content": [
      { "type": "thinking", "thinking": "", "signature": "EosnCkYICxIMMb3L" },
      {
        "type": "tool_use",
        "id": "toolu_01T1x1fJ34qAmk2tNTrN7Up6",
        "name": "get_weather",
        "input": { "city": "San Francisco" }
      }
    ]
  },
  {
    "role": "user",
    "content": [
      {
        "type": "tool_result",
        "tool_use_id": "toolu_01T1x1fJ34qAmk2tNTrN7Up6",
        "content": "Morning fog, then sun. High of 64°F, wind 15 mph."
      }
    ]
  }
]
```